A progress token, as SEP-1686 (created 2025-10-20) described the Model Context Protocol (MCP) of that time, could be passed with a tool call so that the host application received status updates through notifications. The token did not give the client a way to explicitly ask for the call's status. As a result, the server could drop a tool call while the client had no means of knowing whether a response or a notification would ever arrive. SEP-1686 proposed tasks to close this gap.